"Aligned to within about two minutes" tells a reader how much error may be left in a merged plant timeline, whereas the bare word "Aligned" does not. This pair of wordings is how the time-alignment reference in the Claude for Manufacturing plugin shows what its `root-cause-capa` skill expects from Claude, which is a quantified residual uncertainty whenever alignment is reported.